An install command for your language, a tracer provider, and settings given as SDK options or environment variables: these are the parts of one of Claude Platform's two OpenTelemetry tracing forms. Since the install step is per language, look up the command for the language your project uses at `https://platform.claude.com/docs/en/manage-claude/opentelemetry/sdk.md`. The form assembled from these parts is named SDK tracing, as opposed to API tracing.